**I'd rather not put a workspace ID in source code. Can the TypeScript clients for Claude on AWS and Google Cloud pick it up from the environment?**

Both `AnthropicAws` and `AnthropicGoogleCloud` can, and both clients are in beta. Each accepts the workspace ID in one of two ways: as the `workspaceId` option passed to the constructor, or through an environment variable. The variable's name differs by client:

- `AnthropicAws`, from `@anthropic-ai/aws-sdk`, is the client for Claude Platform on AWS and uses `ANTHROPIC_AWS_WORKSPACE_ID`.
- `AnthropicGoogleCloud`, from `@anthropic-ai/google-cloud-sdk`, is the client for Claude Models on Google Cloud (Anthropic managed) and uses `ANTHROPIC_GOOGLE_CLOUD_WORKSPACE_ID`.

Set the variable that matches your client, and the ID stays out of your code.